**I assumed the Managed Agents road trip planner was taken out of claude-cookbooks because it's an app and not a notebook. Is that the actual reason?**

Yes, that is the reason the cookbook's README gives. The road trip planner is a runnable app rather than a notebook, and runnable apps belong in anthropics/claude-quickstarts. The anthropics/claude-cookbooks repository keeps the notebook demos. The split between the two repositories follows the format of the example: the planner app went to claude-quickstarts at `managed-agents/roadtrip-planner`, while the notebook tutorials for Claude Managed Agents, Anthropic's hosted runtime for stateful, tool-using agents, stayed in the cookbooks.